**Screenshot history and prompting advice for a browsing agent**

As a browsing session accumulates screenshots, a developer needs a way to manage that history, and may also want prompting tips and practices for delaying, validating and logging actions. Anthropic wrote this advice for the computer use tool, and it holds for browsers too. Code that executes calls from Claude's browser use tool, `browser_toolset_20260801`, can follow the computer use guidance on prompting, screenshot history and implementation best practices.